**Q: How can I tell when Auto mode stopped something in a Cowork task, and why it did?**

Look for the word "Blocked" in the task's steps. Claude Desktop v6.28899.2 (2026-11-19) improved how Cowork displayed steps that Auto mode stops, in three ways:

- A stopped step said "Blocked" even while collapsed.
- The line above a group of steps counted the blocked ones.
- A blocked file step or agent step opened to show why it was stopped.

Scan the line above each group for the count, find the collapsed step marked "Blocked", and open it to read the reason if it is a file or agent step.